Clients and servers that want to add extra metadata to an exchange in the Model Context Protocol (MCP), revision 2026-07-28, place it in the property/parameter named `_meta`. Not every key there is free for application use. MCP holds back certain key names, `progressToken` and `io.modelcontextprotocol/protocolVersion` among them, for its own protocol-level metadata. Making assumptions about the values stored at reserved keys is prohibited for implementations at the MUST NOT level.